**Q: We've got two Claude Enterprise MCP tunnel installs behind a newly configured forward proxy: one is live, and one's setup failed. Same next step for both?**

The first step differs. For the failed one, run setup again. A failed setup takes precedence even if another case, such as a new install, also describes it. For the live stack, apply the change.

Both then continue the same way: revoke any setup token as soon as setup passes, check the tunnel's certificate authorities (CAs), and run the tunnel client's `doctor` command to confirm that it connects through the forward proxy.

The failed install has extra work. Finish the install or procedure that failed, and then complete the rest of the repair you were following.